Two administrators at different companies, both on Claude Enterprise plans, compared notes over lunch. At Kwame's insurance firm, colleagues could open a shared dashboard and see results from the author's connections. At Lucia's engineering company, that didn't happen. They wanted to know why the same plan behaved differently.

The feature in question is live sharing in Claude Data, which shows people in an organization results from the sharer's connections even if they lack access to the data source. On Enterprise plans, live sharing stays off by default now that it is generally available. Organizations that turned it on during the beta keep it on, however. Kwame's firm had enabled it in the beta, and Lucia's had not. If Lucia wants it, she can turn live sharing on as an admin in Organization settings > Artifacts, where it has its own control separate from Claude Data.